**"Send it as a request that you pay for" doesn't work for everyone**

Message Batches and Claude Managed Agents can't charge a customer through Linked billing, a beta feature of Claude Platform OAuth, so the usual workaround is to pay for that usage yourself. Some organizations have no such workaround: each of their model requests has to be billed to a linked customer, which puts both features out of reach. These are the organizations that Anthropic has *limited to billing customers*. An affected team can ask its Anthropic account team, where one exists, or Anthropic support about the restriction.